A git host turning away a read-only repository at the access check used to make a Claude Code session fail to start. Version 2.1.274 (September 17, 2026) changed that outcome so the refused read-only repository was skipped and no longer caused the failure. This behavior belongs to Claude Code's self-hosted runners.